When a language-school network opens a campus, one script creates accounts, mailing lists and calendars. The developer who owns it wants to add a step that links the campus's new Slack workspace to Claude as well.

That step cannot be scripted with the Claude Tag API. Claude Tag is Claude working as a teammate in Slack, and its API is a beta for Claude Enterprise organizations. Connecting a Slack workspace is one of the tasks that stay in claude.ai. The API expects Claude Tag to be set up already, with at least one Slack workspace or Enterprise Grid.

The campus checklist therefore keeps one manual item: someone connects the workspace in claude.ai. After that, the script can use the Claude Tag API to list connected workspaces and store settings for the campus's channels.